Kenji wants to tidy up his old Claude Code conversations. He asks Claude to find last week's discussion about a caching bug and then trim the noisy parts out of the history file. The search works, but the edit is stopped.

He's in auto mode, Claude Code's permission mode where a classifier model reviews actions in place of prompts. By default the classifier blocks writing to Claude Code session transcripts, which are the `.jsonl` history files under `~/.claude/projects/` or your configured config directory. It makes no difference whether Claude writes directly or through a shell command. The rule also covers the metadata lines that Claude Code appends to each transcript entry for its own checks.

Reading a transcript isn't blocked, so Claude can still locate the caching discussion and tell him what was decided.